**Q: Time config report in Claude for Manufacturing onboarding: what does it cover? Does it say anything if the clocks all agree?**

It covers three things, and it does report agreement. The time configuration report from the plugin's `onboarding` skill gives the declared time zones for each data source, the shift and day boundary rules, and the result of the offset self-check. That check comes from Step 4, where the time interview is followed by cross-checking an event shared between sources for clock skew. The skill tells Claude to include the result even when it is zero, so a check that found no offset still appears in the report.